Back from two weeks of leave, a reviewer for a museum audio-guide writer built on Claude finds an investigation request from Anthropic that finished while she was away. She has findings to add and plans to upload them so that the matter starts up again.

The request is a Safety Case, the file through which Enterprise Frontier Safeguards (in beta) asks a team to investigate a set of messages. Her upload would be a response file at `review-responses/<case_id>.json` in an Amazon S3 Case bucket. It would change nothing: closing is final for a Safety Case, and Anthropic disregards any response file written once the case is closed.

Before drafting anything, she should open the case's file under `review-cases/` and read `status.type`. A value of `closed` means that no response file can affect that case any longer.